The NIH/FDA protocol template that comes with the clinical-trial-protocol skill in Anthropic's anthropics/healthcare repository warns against duplicating eligibility criteria. The same criterion should not be listed as both an inclusion criterion and an exclusion criterion. Age serves as its example: a protocol should not state age >18 years old as an inclusion criterion and also state age ≤18 years old as an exclusion criterion.